**Refusal handling on cloud platforms and in batches**

Developers who call Claude through Microsoft Foundry, Vertex AI or Amazon Bedrock cannot use server-side retries on a second model after a policy decline, because those platforms do not offer the feature. Batch jobs cannot use it either, as the Batches API refuses the parameter. Support on Claude Platform on AWS is not listed in the docs. The feature in question is refusal fallbacks, a beta set through the `fallbacks` request parameter.